A backend engineer at a logistics company spends most of her day in a terminal with Claude Code. Her team already collects its telemetry in New Relic, and she wants to know whether that data can be used from the same window where she writes code.

The New Relic plugin is the listing that matches her question. It appears in the Claude plugin marketplace at claude.com/marketplace/plugins/newrelic, where it is described as "New Relic observability intelligence for Claude Code". According to that listing, the plugin works from the terminal and draws on New Relic telemetry data.

Both points fit her setup: the plugin is made for Claude Code, which she already uses, and its data comes from New Relic, where her team's telemetry already lives. To look further, she can open the plugin's marketplace page, which includes a "View source" link to the plugin's source.